`agent-memory-2026-07-22` is the beta header that replaces `managed-agents-2026-04-01` on Claude Managed Agents memory store endpoints. The two can't be combined there: a request carrying both returns a 400 error. Code that passes `betas` explicitly on memory store calls should therefore substitute the new value for the old one and not append it as a second entry.